How a plugin marketplace's host grants access decides the authentication setting in Claude Desktop on 3P. A host open without sign-in fits the default, `"anonymous"`, which sends nothing. When people read the marketplace through their own accounts, `"userGit"` reuses what their git credential helper holds, and a `url` source receives it as HTTP Basic. An organization that supplies a token from a script chooses `"credentialHelper"`, and the script's output is sent. A `url` marketplace hosted on the inference gateway or bootstrap server can reuse that server's credential through `"inferenceCredential"`. The chosen value goes in the marketplace entry's `credentialKind` key.